**Q: What's the very first API call in Claude Managed Agents? I figured I'd post a model and a prompt to `/v1/sessions` and go from there.**

The first call is `POST /v1/agents`. It creates the agent object, a persisted, versioned configuration holding things like the model, system prompt and tools. A session, which is one stateful interaction with that agent, refers to the agent by ID, so there is no session until an agent exists.

You create the agent only once. After that, every session you start passes the same ID, along with an environment (the template for the container where tools run). In the Python SDK:

```python
session = client.beta.sessions.create(
    agent=AGENT_ID,
    environment_id=ENVIRONMENT_ID,
)
```

A session can override `model`, `system` or `tools` for that session only, but it still needs a pre-created agent to reference.